The payload of a Claude Managed Agents webhook, the HTTPS POST that Anthropic sends when a Managed Agents resource changes state, is a JSON envelope with four top-level fields. `type` holds the value `"event"`, `id` identifies the event, `created_at` is a timestamp, and `data` is a nested object describing what happened.

```json
{
  "type": "event",
  "id": "whe_9d5c1f7e...",
  "created_at": "2026-03-18T14:05:22Z",
  "data": {
    "type": "session.status_idled",
    "id": "session_01XYZ...",
    "session_id": "session_01XYZ...",
    "organization_id": "8a3d2f1e-...",
    "workspace_id": "c7b0e4d9-..."
  }
}
```